**Q: IPv6-only network with NAT64. Any problem running the self-hosted Agent Proxy there?**

There is one. On an IPv6-only network, the self-hosted Agent Proxy can't connect to IPv4-only hosts that your network reaches through NAT64. The proxy, which is in public beta, runs on a machine or Kubernetes pod of its own and forwards allowed requests from Claude Code sessions in your self-hosted environment to the hosts they call. Before you move sessions behind it, list the internal APIs and tools those sessions need and check whether any of them is IPv4-only and reachable only through NAT64, because the proxy can't connect to those.